`medium` is the level that Claude Opus 5.5, Claude Opus 5.6 and Claude Sonnet 5.6 use for their reasoning depth when a Claude API request specifies none, while Claude Opus 5 uses `high`. On the first three, thinking (Claude's internal reasoning) cannot be disabled or given a token budget, so this level is the control for deeper or shallower thought. Go developers change it with the Anthropic Go SDK's `Effort` setting, found under `OutputConfig`.